**I'd love for hosts to start my TypeScript MCP server with a single `npx` command. What do I have to add?**

Two things, according to the SDK v2 guide in the mcp-builder skill of Anthropic's anthropics/skills repository. The first is a `bin` entry in package.json that points at the compiled entry point, with `{service}` replaced by the name of your service:

```json
"bin": { "{service}-mcp-server": "dist/index.js" }
```

The second is this line at the top of `src/index.ts`:

```typescript
#!/usr/bin/env node
```

With both in place, hosts can launch the server with `npx -y {service}-mcp-server`, for example `npx -y github-mcp-server`. The `bin` entry refers to the build output in `dist/`, while the `#!/usr/bin/env node` line is written in the TypeScript file.